# The format field in evaluation test cases

The `format` field of a test case states which output format is expected when Claude performs the task. A code grader, which checks the syntax of generated code, reads this field to know which validator to use, so every test case in the evaluation dataset needs it.

```json
{
    "task": "Create a Python function to validate an AWS IAM username",
    "format": "python"
}
```

If a prompt generates the dataset, adding `format` to that prompt's example output structure is the way to have the field included automatically.